**Finance wants a daily token cap on a research workspace's Claude usage. Are workspace limits only per-minute, or is there something daily?**

There's a daily one: `tokens_per_day`. When a rate limit group's `group.type` is `model_group` (a set of models sharing limits), the Set Workspace Rate Limits endpoint of the Rate Limits API accepts these limiter types:

- `requests_per_minute`
- `input_tokens_per_minute`
- `output_tokens_per_minute`
- `input_tokens_per_minute_cache_aware`
- `tokens_per_minute`
- `tokens_per_day`

Two fast mode types are also accepted, but only where the list endpoints show them for your organization: `fast_itpmca` (input tokens per minute, cache-aware) and `fast_otpm` (output tokens per minute). A request covers a single group, so capping several model groups takes one call each. The endpoint isn't available on Claude Platform on AWS.